**Q: Can't find a `files.download` permission. What authorizes fetching a file's contents?**

`files.get` does. Claude Models on Google Cloud (Anthropic managed) puts two routes under that one IAM permission: `GET /v1/files/{file_id}` for a file's metadata and `GET /v1/files/{file_id}/content` for downloading the content itself. Browsing the collection with `GET /v1/files` is handled by a second permission, `files.list`. All three predefined roles (`roles/claude.admin`, `roles/claude.user`, and `roles/claude.viewer`) hold both `files.get` and `files.list`. One consequence deserves attention when you assign roles: even the read-only `roles/claude.viewer` can download files, because the permission to read a file's metadata is the same one that authorizes its content.